Before people in a Team or Enterprise organization start letting Claude act on websites through its browser extension, Anthropic recommends that admins give them reading on three topics. How to install the extension and what it can do is in "Get started with Claude in Chrome." For the risks and best practices, the article is "Use Claude in Chrome safely." The way users control what Claude can access is set out in the "Claude in Chrome permissions guide."